After a merger, a bus operator's engineering team must pick one cloud for its rider assistant, which asks for arrival times and service alerts in the same reply. One half of the company uses Microsoft, the other Google, and nobody wants to depend on an unfinished feature.

The behavior in question is parallel tool use, where Claude may call multiple tools in one response. It has stable status on Microsoft Foundry and on Claude Models on Google Cloud, in both Anthropic-managed and Google-managed form. It is also stable on the Claude API, Claude Platform on AWS, Amazon Bedrock and Amazon Bedrock (bedrock-runtime).

This feature therefore doesn't decide between the candidates. The team picks a supported model, such as `claude-sonnet-5-6`, and keeps returning one `tool_result` per `tool_use` block in a single user message.